**Can I branch a Claude message thread? I'd like to continue twice from the same response id and compare two follow-up questions.**

A single thread can't branch. Message threads (beta, Messages API) are append-only, and each response `id` can be continued one time. Once you've used an `id` as `previous_message_id`, it is spent, and the next continue request has to reference the latest response.

In code, overwrite the stored `id` after each response instead of holding on to the one from the create request:

```json
"thread": {"type": "continue", "previous_message_id": "<latest response id>"}
```

To try a second follow-up from the same point, take the conversation up to that point from your own copy and send it in full as a new create request, which starts another thread.